**Getting the starting secret onto an on-demand runner VM**

Each on-demand self-hosted Claude Code runner starts with a secret, and on a VM that secret has to arrive by a route other than the VM's user data or its instance metadata. A check that the user data holds no secret is part of preparing runners for the self-hosted Agent Proxy (public beta). The route to use is the secret delivery mechanism that your platform provides.